A meal-delivery company's allergen-free menu writer, built on the Claude API, went through a sweep of models, effort levels and thinking settings on its eval. The developer pasted the three fastest timings into a chat message, and colleagues keep asking how the other setups compared on seconds.

In a measured latency search, each combination of model, effort and thinking is called a configuration, and the results part of the report shows every one of them. The developer may present them as a plot or as a table; either form is acceptable as long as none is omitted. Configurations other than the two chosen results and the baseline (the current setup) can stay at one pass over the tasks, marked indicative. A result that has fewer than three full passes is reported as provisional. The options table separately covers what was tried, lever by lever.